**Multi-step report: request one builds files with code execution, request two should read them. Possible on the Claude API?**

Yes. The container that the code execution tool creates isn't tied to a single request. It persists for 30 days, and later requests can reuse it and find the files left there. Take `container.id` from the first response and send it as `container` on the next call. In Python:

```python
second = client.messages.create(
    model="claude-opus-5-6",
    max_tokens=16000,
    messages=messages,
    tools=[{"type": "code_execution_20260120", "name": "code_execution"}],
    container=first.container.id,
)
```

Here `first` is the earlier response. A later response may carry no `container`, so hold on to the last ID you received, and keep the 30-day lifetime in mind when scheduling the steps.